**Changing a refused Claude request before retrying with its token**

Altering a message, a field or a beta between a refused request and its retry breaks redemption of the fallback credit token (beta `fallback-credit-2026-07-01`); put back what changed, or give up the token. An appended partial response that is mismatched or not accepted also breaks it, but there the token remains usable: drop the assistant message and send again. Both situations return the same 400 message:

```text
fallback_credit_token: request body (including render-shaping fields such as tool_choice/thinking) does not match the original refused request
```